SEP-990, a Model Context Protocol (MCP) proposal created on 2025-06-04, is designed to augment the existing MCP OAuth profile. It does so by supplying an alternative for situations where authorization happens under an enterprise identity provider (IdP). The profile is opt-in: an MCP client can adopt it when necessary. As a Final proposal, SEP-990 reflects the design at acceptance, and the current MCP specification is the authority on present requirements.